Removing a repository, plugin, credential, or domain entry from a Claude Tag Bundle can be hard to undo, since some Claude organizations aren't allowed to add these items through the Claude Tag API (beta, Claude Enterprise only). Swapping one plugin for another in a single request also fails entirely for them: the API refuses a mixed add-and-remove request as a whole. Such organizations are called organizations with restricted changes.